Claude for Financial Advisors is Anthropic's offering for financial advisory teams. Anthropic introduces it under the headline "Focus on financial advice, not admin" and describes it in one sentence: "Claude works across the systems your advisory team runs on, so your time goes to clients." The stated aim is to move advisors' hours away from administrative work and toward clients and the advice itself.